`processingStatus` and `$entry->result->type` answer different questions about a message batch in the Claude PHP SDK. The first belongs to the batch as a whole and tracks its overall progress; a polling loop around `retrieve()` waits for the value `'ended'`. The second belongs to a single result entry and gives that request's outcome: `'succeeded'`, `'errored'`, `'canceled'` or `'expired'`.

```php
$status = $client->messages->batches->retrieve($batch->id)->processingStatus;  // whole batch

if ($status === 'ended') {
    foreach ($client->messages->batches->resultsStream($batch->id) as $entry) {
        echo $entry->result->type, "\n";  // one request
    }
}
```